Dmitri, a network engineer, exports address blocks from a spreadsheet that many colleagues have edited. It contains both `10.0.0.5/24` and `10.0.0.0/24`, some lone addresses and a few IPv6 blocks. He wants it to become his Claude Console organization's list of accepted addresses.

The Claude API's Replace IP Allowlist endpoint (`POST /v1/organizations/ip_allowlist`, in beta, header `anthropic-beta: admin-ip-allowlist-2026-10-22`) takes that list in `ip_ranges`, an array of strings holding every range the list should contain. Each element is an IPv4 or IPv6 range in CIDR notation, or a single address:

```json
"ip_ranges": ["192.0.2.0/24", "2001:db8::/48"]
```

The response returns each range in a normalized form, so `10.0.0.5/24` comes back as `10.0.0.0/24`. Dmitri's two entries are therefore the same network, and sending both causes the 400 error `ip_allowlist_duplicate_range`. He should drop one before sending.